**Three memory version endpoints compared**

In Anthropic's beta API, each memory store has memory versions, which are records of changes made to memories. Three endpoints work with them: list, retrieve and redact. All three paths begin with the same prefix, and they differ in HTTP method and in how much is added after it.

| Action | Method | Path parameters | Ending after `memory_versions` |
|---|---|---|---|
| List memory versions | `GET` | `memory_store_id` | none |
| Retrieve a memory version | `GET` | `memory_store_id`, `memory_version_id` | `/{memory_version_id}` |
| Redact a memory version | `POST` | `memory_store_id`, `memory_version_id` | `/{memory_version_id}/redact` |

Written out in full, the requests are:

```
GET  /v1/memory_stores/{memory_store_id}/memory_versions
GET  /v1/memory_stores/{memory_store_id}/memory_versions/{memory_version_id}
POST /v1/memory_stores/{memory_store_id}/memory_versions/{memory_version_id}/redact
```

Listing has the shortest path. It names only the store, so it is the one request of the three that can be formed without a version ID.

Retrieval keeps the `GET` method and appends the ID of one version. The result is a request aimed at a single memory version within the named store.

Redaction takes the retrieval path and adds a final `/redact` segment. It is also the only one of the three that uses `POST`. Like retrieval, it targets one version and needs both the store ID and the version ID.

Each path therefore extends the previous one: the store's collection of versions comes first, a specific version follows, and the redact action on that version comes last.